**Verifying an MCP tunnel release: what cosign's result permits**

An MCP tunnel in Claude Enterprise runs from artifacts that Anthropic publishes: a Helm chart and container images. Before any of them runs in your environment, you verify the release with cosign. The result acts as a gate, because a chart or image that fails verification must not be installed or run.

Two failures have fixes that you can try on your own.

The first is `tuf refresh failed`, which points at a connection. Allow the verifying machine to connect to `tuf-repo-cdn.sigstore.dev`, or carry out the verification from another machine. Until a verification succeeds, the artifact stays uninstalled.

The second is `no signatures found`, which calls for a review of three inputs:

1. The cosign version is 3 or later.
2. The address of the artifact is the public one on `us-docker.pkg.dev`.
3. The digest matches the one published in the MCP tunnel releases list.

After checking all three, verify again. If cosign still prints `no signatures found`, self-service ends there: leave the artifact unused and contact your Anthropic account team.

Every other cosign error goes straight to the account team, without the checks above.

For a research preview tunnel in claude.ai, whose page shows a **Beta** badge or **Beta token** or has no **Connect tokens** section, this guidance applies only on release 3.0.0 or later.